Omar took over a Claude apps gateway from a colleague who had left the company. The host's environment already contained `AWS_USE_FIPS_ENDPOINT=true`, and one of the gateway's upstreams, the providers it sends requests to, was Amazon Bedrock with no `base_url` filled in. He wanted to know whether that pairing deserved a second look.

The gateway itself now raises it. The Claude Code 2.1.359 release of January 5, 2027 added a Claude apps gateway startup warning for when `AWS_USE_FIPS_ENDPOINT=true` is set and an Amazon Bedrock upstream has no `base_url`. Both conditions must hold: the variable is set to `true`, and a Bedrock upstream lacks `base_url`. Since the check happens at startup, Omar should watch for the warning when the gateway starts and then review the variable and that upstream's configuration together.